**How do I recognize that my Zoom integration has a token or permissions problem rather than some other bug?**

The Token and Scope Troubleshooting guide in the Zoom plugin for Claude names four typical signs. Three are error messages returned by Zoom:

- `Invalid access token`
- `Access token is expired`
- `does not contain scopes:[...]`

The fourth is not an error string at all but a pattern of behavior: the integration "works for me but not for other users/accounts". If you see any of these, the guide treats it as a token or scope problem and has you work through its triage checklist, starting with which app type and token you are using.